At Farid's logistics company, every model request passes through an internal gateway that gives the models its own names. He is configuring security scans and wants to know which model steps in as the backup, and how to name it.

In the Claude Security Plugin's GitHub Action on a cloud provider, Claude Opus 4.8 is the fallback in a Fable scan, meaning a scan run by the default model, Claude Fable 5.2. It is also the fallback for auto mode's classifier, which checks the scan's commands. The input that names it is `default_opus_model`. Without that input, the classifier falls back to an Opus model.

Behind a model gateway, the plugin's CI guide says to set `default_opus_model` to the gateway's name for Claude Opus 4.8, so Farid looks that name up. For comparison, the guide's Google Cloud sample uses `default_opus_model: claude-opus-4-8`.